# Troubleshooting Guide: The Model Has No Skill List on Amazon Bedrock

In Claude Managed Agents on Amazon Bedrock, a session's sandbox can be given a folder of skills, and the model can be given a list of them. Without that list, the model gets only the path of the folder and must locate the skills on its own. The questions below narrow down why a list, or a skill on it, might be absent.

**Does the session's agent have `bash` enabled?** If not, there is no list, because an enabled `bash` tool on that agent is the condition for getting one.

**Was `bash` enabled on a roster agent instead?** That has no effect. Only the `bash` settings on the session's agent count, and they extend to each agent in that agent's `multiagent` roster.

**When did the settings change?** If they began to allow the list only after the session's first model request, the list can be missing.

**Did the sandbox start slowly?** A slow start is the other circumstance in which the list can be missing.

**Is one particular skill absent?** Check the layout. A folder with a `SKILL.md` file of its own is treated as a single skill. Otherwise the skills are the direct subfolders that contain a `SKILL.md` file.

To inspect the agent's versions, call List Agent Versions:

```
GET /anthropic/v1/agents/{agent_id}/versions
```

To read fields such as `tools`, retrieve the agent by its `id`, adding `version` for a version that is not the current one.